Phone numbers and phrases like "same as last time" keep landing in the contact column of a music festival's volunteer roster. The PHP script behind it asks Claude for an email address in the prompt and filters bad entries with a regular expression.

Structured outputs, which makes Claude's response follow a JSON schema, lets the Claude PHP SDK state the expected format on the property itself:

```php
class Volunteer implements StructuredOutputModel
{
    use StructuredOutputModelTrait;

    #[Constrained(format: 'email')]
    public string $email;
}
```

The `format` argument of the `#[Constrained]` attribute stays in the schema that the SDK sends, so the Claude API enforces it. `const` gets the same treatment: it is also sent in the schema and API-enforced. Other arguments behave differently. `minLength`, `maxLength`, `minimum`, `maximum` and `multipleOf` are removed from the sent schema, added to the description, and validated by the SDK against the response.